A general goal to "improve detection" is less useful than a list of the attacker techniques a team can and cannot detect, Anthropic says in "Preparing your security program for AI-accelerated offense." Lateral movement and credential access are the areas where it says coverage should come first. Building that picture calls for a standard vocabulary of techniques, and the one Anthropic recommends mapping against, already used by most detection tools, is MITRE ATT&CK.